**Q: Can't find `setup_agent.py` or `update_agent.py` in the claude-quickstarts Sentry example. Bad clone?**

Your clone is not the problem. Three Python scripts from the old anthropics/claude-cookbooks version of the Sentry × Claude Managed Agents example were removed when it moved to anthropics/claude-quickstarts: `setup_agent.py`, `update_agent.py` and `agent_config.py`.

In the quickstarts version, the vault, environment and agent are defined in `agents/sentry-triage/*.yaml` and created with `./agents/setup.sh` and the `ant` CLI. Changing the agent means editing that YAML and running `./agents/setup.sh` again. The last version of the old code is in claude-cookbooks at commit `a97b9a2`, under `managed_agents/sentry`.